Say Anthropic refuses your Amazon S3 bucket for Transcripts and Safety Cases, and you would like to save the workspace's **Sealed Safety Data storage** selection by itself. For Enterprise Frontier Safeguards (in beta) on Claude Platform, a choice under **Safety Case and Transcript storage** does this, although the page doesn't necessarily show it; when it's missing, your Anthropic account team is the contact. The option to select is labeled **Not copied to your storage**.